**Troubleshooting: file access in self-hosted Managed Agents workers**

These entries cover the Python, TypeScript and Go SDK workers for self-hosted sandboxes in Claude Managed Agents (beta). File access there is governed by `AgentToolContext`, the execution context that defines the working directory and path policy for tool calls.

**The file tools cannot reach a directory outside the working directory.**
Add it to `allowed_roots` (TypeScript `allowedRoots`, Go `AllowedRoots`). That option extends the reach of `read`, `write`, `edit`, `glob` and `grep` beyond the working directory.

**`write` or `edit` refuses a path.**
Check whether the path sits under an entry in `read_only_roots` (TypeScript `readOnlyRoots`, Go `ReadOnlyRoots`). Those two tools refuse paths beneath such directories.

**The refused path is in a memory store that nobody listed as read-only.**
Look at how the store was attached to the session. `EnvironmentWorker` fills in the roots for memory stores without being asked. Each store's directory joins `allowed_roots`, and a store attached with `access: "read_only"` joins `read_only_roots` too.

**A shell command touched files outside the allowed directories.**
The path policy was never meant to stop this. It guards the file tools only, it is not a sandbox, and `bash` falls outside it. The standard toolset includes `bash`: `beta_agent_toolset_20260401(env)` in Python, `betaAgentToolset20260401(ctx)` in TypeScript and `agenttoolset.BetaAgentToolset20260401(env)` in Go each take an `AgentToolContext` and return `bash`, `read`, `write`, `edit`, `glob` and `grep`. With `EnvironmentWorker`, a `tools` factory (Go `ToolsFunc`) lets you supply a different list, and the worker answers no tool that is missing from it.